A jeweler wants a three-part promotional clip for a new ring collection and asks Claude to write one prompt for each part. Her instinct is to request a slow zoom in the first part and a pull-back in the last.

The QuickDesign skill, in the anthropics/claude-plugins-community repository on GitHub, covers this in a reference file named first-frame-not-camera-motion.md. It applies to multi-segment videos made with Seedance R2V, the reference-to-video mode of the Seedance video model. The file says that each segment's prompt should describe the starting framing or composition: wide, medium, close or over-shoulder. It should not describe a camera-motion arc such as a slow zoom-in, a pull-back or a static hold, because the file calls such language unreliable across segments. The jeweler's prompts therefore each open with a composition like "Medium shot framing chest-up" and drop the zoom and pull-back.